**Before and after: ending the interception exemption for an MCP tunnel client**

A forward proxy that intercepts TLS can treat a Claude Enterprise MCP tunnel in one of two ways: exempt the tunnel client (`tunnel-client`), or inspect all of the tunnel stack's connections. Suppose a team moves from the first to the second.

**Before.** The proxy leaves `elm.relay.anthropic.com` and `maple.relay.anthropic.com` out of interception. The exemption is scoped to the tunnel stack's egress addresses, which keeps other machines under inspection and under Tenant Restrictions.

**Newly required.** The tunnel client reaches those two hostnames over WebSocket, with all calls sharing the connection. For them, the inspecting proxy must:

- permit the WebSocket upgrade over HTTP/1.1;
- leave the `Authorization` and `X-Relay-*` headers unchanged;
- accept binary messages as large as 128 KiB;
- forward every binary message, ping, and pong without adding delay.

**Newly exposed.** Under full inspection, the forward proxy can read both the connect token and the setup token. It is also able to send requests of its own to your MCP servers.

**Unchanged.** Three settings hold under either choice. The `anthropic-beta` header passes unmodified in the requests that the setup component (`setup`) sends to `api.anthropic.com`. The `Authorization` header stays out of the proxy's logs. An organization that uses Tenant Restrictions keeps `api.anthropic.com` intercepted and lists the organization that owns the tunnel in its Tenant Restrictions list. That interception was already needed while the tunnel client was exempt.